The head of a customer accounts group has two complaints. Her reps rarely look at product usage numbers, and they often hear about a customer's new signup days after it happened. She wants updates delivered to the places reps already read.

Anthropic describes building both kinds of update with Claude Code. According to Anthropic, an engineer on its Revenue Operations team created automated email systems that pull first-party usage data from Databricks and turn it into personalized account alerts containing charts and insights. Anthropic also says Claude Code enabled the rapid development of Slack notification systems that send a message when customers create new Anthropic organizations, so that sales teams stay informed in real time.